A team tuning a Claude-based IT helpdesk agent has several tested versions. Some changed the prompt and others changed the tools, and they track which is which in a spreadsheet.

The report builder for evals made with `/claude-api build-eval` accepts an optional `summary.json` in a variant directory, the folder holding one version's results. Its fields are `description`, `label`, `target` and `suspicious`. The `target` field records which part of the app was changed and takes one of four values:

- `"system_prompt"`
- `"skill"`
- `"tools"`
- `"code"`

For the version that reworked the agent's tool definitions, the team writes `summary.json` in that version's directory, for example `v2`, with `target` set to `"tools"`.

Directories without the file still work. If `summary.json` is missing, the report builder falls back to the first line of `change.md`, the note explaining what changed and why.